**Our on-call rotation gets a pile of `tools_changed` and `messages_changed` results from Claude's cache diagnostics. How do we rank them?**

Sort by `usage.cache_read_input_tokens`. Any `*_changed` type in `cache_miss_reason` (`model_changed`, `system_changed`, `tools_changed`, `messages_changed`) means the Messages API request differed from the one named by `previous_message_id`. The cache read count shows how much that hurt.

With low or zero cache reads, fix the cause that `type` names. For `tools_changed`, send the same tool list in a fixed order with deterministically serialized schemas. For `messages_changed`, treat the history as append-only.

With high cache reads, which is rare, the change came late in the prompt and an earlier `cache_control` breakpoint still hit. Those cases are worth fixing but low impact, so they can wait behind the first group.